`draft-in-my-voice` is a skill in the XO Medtech plugin for Claude. It drafts or redrafts an outreach email or a LinkedIn message for an XO Medtech contact, using one of the voice prompts that the user has saved. The same skill can also save a new voice prompt.